If the Docker Compose machine you set up first for a Claude Enterprise MCP tunnel is going away, the hosts added later still depend on its server certificate and certificate authority (CA). Pick one of them to take over. It receives the contents of `data/`, minus `connect-token`, with owner and mode unchanged, then the daily renewal, and finally both of its containers are created again. Remove transfer copies while preserving your `data/` backup. This promotion is the "move the CA" step, required only in this situation.